**A teammate attached credentials that you stored**

Finding that another engineer's Claude Managed Agents (beta) session uses credentials you saved is expected behavior. Access follows the API workspace and the person's role in it: holding the developer role or above is enough to create credential stores, view their metadata and attach them. Your teammate never saw the secret values, because those cannot be read back. These credential stores are vaults, and they are workspace-scoped.